Making a button click run a method of the window takes one statement in the GTKmm code of the Zoom plugin's SDK Wrappers and GUI Integration guide. GTKmm is the C++ wrapper for GTK, and the case shown is the Join Session button of a Linux Zoom Video SDK demo, whose click should trigger `MainWindow::on_join_clicked`.

```cpp
m_joinButton->signal_clicked().connect(sigc::mem_fun(*this, &MainWindow::on_join_clicked));
```

Here `sigc::mem_fun` pairs `*this` with the method, and the result is passed to `signal_clicked().connect`.